**Presenting a peer comparison to a committee or client with Claude**

Investment committee discussions and client meetings are the intended settings for a finished sector comparison, and Claude can put the analysis into slides for them. The prompt lists each slide in order: title, market overview, comparative metrics table, growth trajectory charts, valuation comparison using P/E and PEG ratios, and the investment recommendation. That adds up to a 6-slide PowerPoint presentation, which is the output of the Create phase, the last step in Claude's competitive analysis workflow.